**No client application will start in a Claude for Government organization**

Client applications cannot start for a Claude for Government organization that has every Claude product turned off. Products here include Claude Desktop, Claude Code and Claude for Microsoft 365. Turning one on happens on the Config page, and either the organization owner or the tenant administrator can do it. The Readiness page records the missing step under the name **Enable a product**.